Claude Code work can move between your terminal and the cloud in either direction, and each direction has its own control. To send a local task off to run in the cloud, use `--cloud`. To bring a Claude Code session that is running in the cloud down into the terminal on your machine, use the teleport command, typed as `/teleport`.